Kenji's engineering firm built its own search tool over technical references and hosts it as an MCP server. He wants people using the Claude Office add-in to get answers from that tool instead of the built-in web search.

Listing `web_search` in the manifest's `disabled_features` key removes the native web_search and web_fetch server tools, whose queries otherwise egress to Anthropic's third-party search provider. The user-facing web-search toggle disappears too. Code execution is unaffected.

```bash
disabled_features='web_search'
```

Kenji pairs this with `mcp_servers`, a JSON array of customer-hosted MCP servers the add-in connects to directly. An entry looks like this, with his own URL and label substituted:

```bash
mcp_servers='[{"url":"{{gateway_url}}/deepwiki/mcp","label":"DeepWiki","headers":{"Authorization":"Bearer {{gateway_token}}"}}]'
```

The claude-for-msft-365-install manifest command's instructions state that with native search disabled, the model uses the attached tool.